`DELETE /v1/environments/{environment_id}` runs DeleteEnvironment in the Claude Managed Agents beta. It deletes the environment identified in the path and responds with HTTP status 204. In the Python and TypeScript SDKs the equivalent method is `client.beta.environments.delete`, which sets the beta header automatically.

```
DELETE /v1/environments/{environment_id}
x-api-key: <key>
anthropic-version: 2026-10-21
anthropic-beta: managed-agents-2026-04-01
```